The environment picker at claude.ai/code lists Claude Code self-hosted environments alongside Anthropic-hosted ones, and choosing one there routes a new session to it. A self-hosted environment runs the session on your organization's infrastructure through a runner process; the feature is in public beta on Team and Enterprise plans. For the first test session, select either a public repository or a repository that the runner host can already clone by its HTTPS URL without being asked for credentials.